**Q: Our real MCP servers are weeks away. What commands give me a throwaway backend for smoke-testing the MCP tunnel Helm chart?**

Use Anthropic's `hello-mcp` sample. First create the namespace:

```bash
kubectl create namespace mcp-tunnel --dry-run=client -o yaml | kubectl apply -f -
```

Next, feed the sample manifests to `kubectl -n mcp-tunnel apply -f -`. They define three objects: the `hello-mcp-src` ConfigMap holding the Python server, a single-replica `hello-mcp` Deployment, and a `hello-mcp` Service on port 9000.

Finally, make the sample the route in the chart's `values.yaml`:

```yaml
gateway:
  config:
    routes:
      echo: http://hello-mcp:9000
```

MCP tunnels on Claude Platform are a research preview, and access has to be requested.